When a Go developer passes a limit of 10 to the member list of the Claude Admin API, the number is wrapped as `anthropic.Int(10)` and assigned to the `Limit` field of a params struct. Admin API parameter types in the Go SDK share a naming pattern, and the one for listing members is `anthropic.BetaOrganizationUserListParams`. It is passed after the context argument:

```go
users := client.Beta.Organization.Users.ListAutoPaging(ctx, anthropic.BetaOrganizationUserListParams{Limit: anthropic.Int(10)})
```